**Q: After the ip-legal invention screen runs, what do I end up with, and where is it saved? I'm not a lawyer, if that matters.**

The `invention-intake` skill in Anthropic's ip-legal plugin (anthropics/claude-for-legal) writes an invention screen memo, with a work-product header applied according to your role. The memo goes to the matter folder if a matter is active, and otherwise to the practice outputs folder. The skill closes with a decision tree of five routes: a prior-art search, inventor follow-up, specialist review, a decline with a thank-you, or the trade-secret route. Your role does matter, because the skill adds a non-lawyer gate at the close when the user's role is non-lawyer.